The `termination-review` skill in Anthropic's employment-legal plugin tells Claude, "Do not state the day count from memory," for the consideration period under OWBPA, the federal law governing releases for employees 40 or over. According to the skill, that period differs between an individual termination, a group RIF (reduction in force) and a group exit incentive, and the rule also depends on the employee's age and the number of employees affected. Claude is to research the currently operative rule for the specific situation, research any state-law analogs, and cite primary sources.